**Does a rate limit group named "Claude Opus 5.5" cover just that one model?**

Not necessarily. In the Rate Limits API, `display_name` is a label for display, and an entry can cover models that the label doesn't name. The `models` list is what shows every model ID and alias counting against the group's limits.

In Anthropic's example response from `/v1/organizations/rate_limits`, the entry labeled "Claude Opus 5.5" lists both `claude-opus-5-5` and `claude-opus-5-6`, so Claude Opus 5.6 and Claude Opus 5.5 share one set of limits. The "Claude Opus 4.x" entry lists five strings: `claude-opus-4-5`, `claude-opus-4-5-20251101`, `claude-opus-4-6`, `claude-opus-4-7` and `claude-opus-4-8`. Read `models` from your own response, since it changes when Anthropic moves a model between groups.